**Q: How much more usage do Claude Team seats give compared with Pro? Actual numbers, please.**

Anthropic measures it against the Pro plan's per-session usage allowance. On the Claude Team plan, a Standard seat includes 1.25x that allowance, and a Premium seat includes 6.25x. The multipliers describe the per-session allowance only. Both seat types are additionally subject to a weekly usage limit, and that weekly limit applies across all models rather than being counted separately for each one. A Premium user therefore has five times the per-session allowance of a Standard user but still works under a weekly cap.